A URL that Anthropic compares but never contacts is what a SPIRE federation issuer for the Claude API has once its signing keys are registered directly. The `issuer_url` then serves only as the value checked against `iss` in each JWT-SVID identity token. You obtain the keys yourself from the SPIRE discovery provider and copy what its `keys` array contains:

```bash
curl https://oidc-discovery.prod.example.com/keys
```

Outdated keys that remain registered keep Anthropic's trust with no end date. The setting behind all of this is `inline` mode, written `"jwks": {"type": "inline", "keys": [...]}`.